# On-call runbook: an agent went quiet and spend may be the reason

**Scope:** Claude Managed Agents sessions created with a budget, handled through the Python SDK. Budgets are in beta (header `managed-agents-2026-04-01`) on the Claude API, Claude Platform on AWS and Claude Models on Google Cloud (Anthropic managed).

**1. Confirm the cause.** Look for a `session.status_idle` event whose `stop_reason` is `budget_reached`. Directly ahead of it is a `session.usage` event, which shows up in the events list and on the session stream. The session emits a usage event before going idle for any stop reason, so the usage event alone does not prove that the budget was hit.

**2. Check the spend.** `usage.list_cost` is the session's consumption at public list rates. Expect it to equal `max_list_cost` or exceed it by a small amount. The model request that crossed the cap was allowed to finish before the pause, so the overshoot is not a billing fault.

**3. Do not interrupt to unstick it.** With all threads paused at the cap, a `user.interrupt` is accepted, is absent from the event list, and stops no thread, since none is running. It can still pause open workflow runs, and those will not come back with the budget update.

**4. Set a new cap.** The amount is a string in US cents, so `"500"` means $5. It must be strictly above the consumed list cost.

```python
updated_session = client.beta.sessions.update(
    session.id,
    budget={
        "type": "limit",
        "max_list_cost": {"amount": "500", "currency": "USD"},
    },
)
print(updated_session.budget.max_list_cost.amount)  # 500
```

**5. Send nothing further.** Once the update is accepted, the work that the budget paused picks up on its own. Every workflow run that the budget paused receives a `workflow_run.status_running` event. Removing the budget resumes work in the same way, but the session can never be given a budget again.